# Worked example: a campaign project on Claude Enterprise

Priya leads a marketing team whose company uses a Claude Enterprise plan. She wants a project where five teammates can work with Claude on a spring launch.

She goes to claude.ai/projects (hovering over the left side of her account and clicking "Projects" leads to the same place), clicks "+ New Project" in the upper right corner, and enters the name "Spring launch" with a one-line description.

Because she is on Enterprise, she is asked about visibility, a choice that Team plans also offer. "Share with your broader organization" would let everyone at the company view and use the project, where administrators have enabled it. Priya wants only her team involved, so she picks "Keep it private," which restricts the project to her and the members she invites.

Her organization also requires project tags, a beta Enterprise feature for tracking spend by cost code. She sets a value for every required tag. Tag names and values can be seen by all users in the organization, so sensitive information has to stay out of them, and she enters only the cost code.

To bring in her team, Priya opens the project and clicks "Share project," to the right of the project name. She could add people individually by name or email address, but she pastes all five email addresses at once for bulk sharing. She selects a permission level for each person, "Can view" or "Can edit," and clicks "Share" to send the invitations. Then she starts the first chat inside the project.